A legal-tech team tags 30,000 contracts overnight. Every request carries the same long rulebook, and the jobs go through the asynchronous Message Batches API on Claude Platform. The team marked the rulebook for reuse, yet only some requests read it from cache, and they suspect a bug.

Prompt caching, which lets the Claude API resume from a previously processed prompt prefix marked with `cache_control`, does work with Message Batches API requests. Cache hits there are provided on a best-effort basis, though. Batch requests can be processed concurrently and in any order, so a hit on each request is not guaranteed, and a mix of hits and misses is consistent with correct setup. The team can measure the outcome by comparing `cache_read_input_tokens` (tokens read from cache) with `cache_creation_input_tokens` (tokens written to it). Using the 1-hour cache can improve the hit rate.